An HR business partner sees that each person on a team now works faster with AI, yet handoffs still fail because context gets lost between colleagues. He wonders whether anyone is trying agents on that problem.

As of Anthropic's July 2026 article, Rakuten's Yusuke Kaji was exploring it. Claude Code had sped up his own work and his colleagues', but he saw the hard part of any organization as alignment between people, matching one person's context and taste to another's. He was testing agents that "coordinate or organize, more like a manager," holding the nuance that usually gets lost between team members. This was described as an exploration, not a finished result.

Kaji also stated how Rakuten regards such agents: "We do not see AI agents as future colleagues or competitors. They are systems around us."